A client who remarried and now has a young child asks her advisor whether her accounts still line up with her updated estate plan. Step 5 of the estate-and-tax-brief skill, in Anthropic's Claude for Financial Advisors plugin, checks each account and position against the plan on two questions. The first is whether the titling matches: the plan might say "held in the Smith Family Trust" while the account is still titled individually. The second is whether the named beneficiary lines up with the plan's intent. Examples of a mismatch include an ex-spouse still listed, a minor named directly with no trust or UTMA wrapper, and no beneficiary on file at all where one is expected. The same two checks apply whether the `titling-compare` subagent runs the comparison or it is done by hand.